**`client_composed` on `SDKUserMessage` (TypeScript Agent SDK)**

`client_composed` is an optional field of the user input type `SDKUserMessage` whose only value is `true`. With it set, Claude Code delivers the message text exactly as written: `@path` mentions stay unexpanded, and text beginning with `/` isn't run as a command. While the `verbatimPrompts` option is on, the SDK adds the field to every message. It needs both TypeScript Agent SDK v0.3.280 or later and Claude Code v2.1.248 or later.

```typescript
const message: SDKUserMessage = {
  type: "user",
  message: { role: "user", content: "/usage is the text shown on the help button" },
  parent_tool_use_id: null,
  client_composed: true,
};
```